Claude Code's implementation of an activation vector extraction method in the open-source library vLLM, done for Rakuten in seven hours, achieved 99.9% numerical accuracy compared to the reference method. Anthropic's case study on Rakuten says this result, combined with Anthropic's commitment to responsible AI that aligned with Rakuten's values, convinced Rakuten's leadership that Claude Code could transform the company's development process.